**Worked example: a hypertension and diabetes visit under the icd10-cm-skill**

This hypothetical outpatient note shows how the icd10-cm-skill, the ICD-10-CM diagnosis-coding skill in Anthropic's Claude for Healthcare plugin, selects and refines codes.

*The note:* The patient comes in for blood pressure management, and the assessment documents resistant hypertension. The assessment also reads "type 2 diabetes, stable, continue current plan". The lab results show an elevated A1c. A routine social-history line mentions smoking, and the history notes a stent.

*Ordering.* Citing the ICD-10-CM Official Guidelines for outpatient coding, the skill says the claim reflects the encounter, not the chart. The reason for the visit comes first, followed by conditions evaluated, managed or treated, and then chronic comorbidities only if they were addressed or changed medical decision-making. Hypertension is the reason here. Diabetes qualifies as managed, because "stable, continue current plan" counts, as a medication refill would.

*Hypertension.* Resistant hypertension, I1A.0, is an add-on code. It accompanies the base code and never replaces it, so I10 stays on the claim with it.

*Diabetes.* The elevated A1c does not establish "T2DM with hyperglycemia". The skill requires the clinician's own assessment to link a complication, rather than letting it be assembled from labs, vitals or imaging. The same holds for an echo finding and a heart-failure subtype. Since this assessment names diabetes alone, it is coded unspecified, E11.9.

*Left off.* Nicotine dependence (F17.x) and device or stent status (Z95.x) appear only in passing. Status, lifestyle and counseling codes, a group that also includes alcohol use (F10.x), long-term medication (Z79.x) and counseling (Z71.x), go on the claim only when the item is a substantial focus of the visit.

The draft claim is I10, I1A.0 and E11.9.